A librarian named Wen has just chosen five points from Claude's list of ideas for one part of a proposal to extend opening hours. She has a nagging sense that something she cares about never appeared on the list, and she'd like to raise it before any prose is written.

Anthropic's doc-coauthoring skill, a document-writing workflow for Claude found in the anthropics/skills GitHub repository, has a step for that moment. It is called Gap Check, and it is Step 4 of the six steps that each section goes through in Stage 2, Refinement & Structure. It falls after Curation, where the user picks which brainstormed points to keep, remove or combine, and before Drafting.

In Gap Check, the skill tells Claude to ask, based on what the user has selected, whether anything important is missing for that section. Wen can name her missing point in reply.